**Q: We're already on a current-generation Claude model and the prompt is well tuned. I just want to trim spend. Is lowering effort until quality drops all there is to it?**

Sweeping effort downward from your current setting is the right approach for that steady-state case, with one mandatory addition: a single probe of the next model tier up at low effort. A sweep from below has a blind spot. If it finds quality fine and cost high on your current tier, nothing prompts it to escalate, so a cheaper and better configuration one tier up at low effort never gets tested. Measured cost bands of adjacent tiers overlap, which makes skipping that probe unsafe. One extra eval run closes the gap.